**Which header and platforms do I need for Claude Managed Agents?**

*We build on Amazon Bedrock. A teammate says Managed Agents only exists on Anthropic's own API. True? Is there a header involved?*

Your teammate is mistaken. Claude Managed Agents is offered on four platforms: the Claude API, Amazon Bedrock, Claude Platform on AWS, and Claude Models on Google Cloud (Anthropic managed). Its status is beta on every one of them, so Bedrock is covered, but as a beta feature.

The beta header value for Managed Agents is:

```
managed-agents-2026-04-01
```

Use that string exactly as written, including the `2026-04-01` date at the end.